**A timer in the agent loop**

Users of a website-builder service complain that its coding agent takes ages. Logs show Claude Opus 5.6, called through the Claude API, sitting on builds, test suites and scripts, which this model can spend a long time running.

The fix lives in the application's loop. Time each command, and when one exceeds 15 seconds, send a reminder as a system message, meaning a message added to the running conversation rather than an edit to the system prompt. The reminder opens with "One of your commands was slow. From now on, make slow commands finish sooner," then asks for parallel runs while keeping every check and safeguard.

Send it no more than once per minute, even if several slow commands finish close together. Leave every reminder in the conversation history instead of removing older ones.